**Evidence from AWS when Claude can't use a federated role**

An admin has connected an AWS role to Claude Tag through federated agent access, Claude keeps reporting `injection failed` with HTTP 502, and checking the IAM OIDC identity provider and the trust policy hasn't fixed it. The next move is a report to the Anthropic account team. For an AWS role connection, the record from your side that goes into that report is the CloudTrail event. No token should be part of the message.